**Running short of room for Cowork**

A freelance bookkeeper uses Cowork in Claude Desktop most days to prepare client spreadsheets. He suspects that leftover files are filling Cowork's storage, and he is tempted to dig through folders and delete anything that looks temporary.

Claude Desktop has a menu option for this job. Version v1.11847.5 (2026-06-09) added "Free Up Cowork Disk Space", found under Help > Troubleshooting. He opens the Help menu, chooses Troubleshooting and selects that option instead of guessing which files can go.

The same release also made part of the housekeeping automatic. Cowork began cleaning up caches and old temporary files on its own when its workspace disk runs low. The trigger for that automatic cleanup is low space on the workspace disk, while the menu option is there for him to choose himself.